# Worked example: one monthly workload priced across Claude models

A code-analysis service sends 40 million input tokens and receives 6 million output tokens each month on the Claude API, without caching. Holding those token counts fixed, the bill is 40 times the input price plus 6 times the output price (prices per million tokens, MTok).

| Model | Input / output | Monthly cost |
|---|---|---|
| Claude Fable 5.1 | $10 / $50 | $700 |
| Claude Opus 4.8 | $5 / $25 | $350 |
| Claude Opus 5 | $5 / $25 | $350 |
| Claude Opus 5.5 | $4 / $20 | $280 |
| Claude Opus 5.6 | $4 / $20 | $280 |
| Claude Sonnet 5.6 | $2 / $10 | $140 |

Opus 4.8, the most capable Opus 4 model, charges standard rates across its 1M context window, so large repositories add no long-context premium. Opus 5 is a drop-in upgrade from it at equal price and features, and at half the cost of Fable 5.1, although the Fable models remain the highest-capability tier.

Opus 5.5 saves $70 against Opus 5 and keeps the same tokenizer, 1M context and 128K output. Opus 5.6, the current Opus and default model, holds that price, just as Sonnet 5.6 holds the price of Claude Sonnet 5.5.

Caching changes the arithmetic per model. Cache reads cost $0.20 per MTok on Opus 5.5 and Opus 5.6 and $0.10 on Sonnet 5.6. A 700-token prompt falls below the 1024-token cache minimum of Opus 4.8 but meets the 512-token minimum of Opus 5. Opus 5 traffic also counts against its own rate-limit bucket, apart from the combined Opus 4.x pool.